**Billing a linked customer without their access token**

A customer's OAuth access token isn't required to bill them under Linked billing's default settings, and an expired token doesn't stand in the way either. Send the request as your operator service account, identify the customer by user profile, and put `bill_to: "user_profile"` in `billing_policy`. Any linked customer can be billed like this. In the Claude Platform OAuth beta, this default behavior is called operator-only authentication.